Activation of a nested skill, under SEP-2640 (the MCP Skills Extension, created 2026-04-23), requires fresh, explicit user consent. A nested skill is one inside another skill's directory tree. Activating it means loading it as a skill in its own right, whether through the host's skill-loading machinery or by giving effect to its frontmatter. Approval is per skill, so approval of the enclosing skill does not substitute. Once activated, the nested skill's frontmatter takes effect under the same rules as any other MCP-served skill, including the approval gate on `allowed-tools`.